**Leaving an agent session running without an open-ended bill**

A developer who wants to leave a Claude Managed Agents session running, and who also wants a ceiling on what it costs, can set a budget on that session. Anthropic introduced this option for API accounts on August 7, 2026, in a changelog entry titled "Set spend limits on your sessions in Claude Managed Agents." The capability, known as session spend limits, works by pausing a session whose spend at list rates has reached the cap.